**I spent ages getting the perfect angle on my protein in Claude Science. How do I recolor the chains, and can I bookmark this view so it's still there tomorrow?**

For the chains, open the protein in your chat and select **Properties**, which changes their style or color.

For the view, select **Scenes**, then **Save scene**. A scene in the Claude Science protein viewer is a saved view that you can come back to while you explore the structure. It won't serve as a lasting bookmark, though: scenes are temporary, and you lose them when you reload the page. Use them to move between views as you work, and expect to set up the angle again after a reload.